Tomasz, a freelance web developer, has installed two add-ons of his own in Claude Code. One tidies prompts and the other processes them, and he needs the tidying to happen first.

Both are mods, and Claude Code has a rule for mods you install: a mod runs before the mods it lists under `dependencies` in its manifest. Tomasz lists the processing mod under `dependencies` in the tidying mod's manifest, and the tidying mod's hooks come earlier in the chain.

Alternatively, he can keep both hooks in one module, where they run in the order `register` called `on`:

```javascript
on('prompt.submit', async ($, e, next) => {
  return next({ ...e, text: e.text.trim() })
})
on('prompt.submit', async ($, e, next) => {
  $.ui.log('Prompt: ' + e.text)
  return next(e)
})
```

For a prompt typed as plain text, the second hook receives the trimmed text, because it was registered second.